**Porting web tool settings from Python to another SDK**

When a Claude Managed Agents configuration (beta header `managed-agents-2026-04-01`) for `web_search` and `web_fetch` is rewritten from Python into another language, the snake_case names change. In C# or Go every word is capitalized: the per-tool array becomes `Configs`, its fields become `AllowedDomains`, `BlockedDomains`, `UserLocation` and `MaxContentTokens`, and the environment's host list becomes `AllowedHosts`. For Java or PHP the first word stays lowercase, which gives `allowedDomains`, `blockedDomains`, `userLocation`, `maxContentTokens` and, for the environment, `allowedHosts`.